To manage campaigns through natural language, an ad management plugin needs a connection to the advertiser's accounts. OAuth 2.1 is the authentication method that one such plugin in the Claude marketplace uses for that connection. The plugin is Adspirer Ads Agent, and the OAuth 2.1 authentication to the advertising accounts runs through the user's own Adspirer account.